`/workspace` and `/tmp` fare differently when a self-hosted Claude Managed Agents sandbox on Kubernetes or Docker Compose stops at its limit of about 1 hour and the turn moves to a new sandbox. Files in `/workspace` are kept, including those left behind by the interrupted tool call. Files in `/tmp` are lost. Unsaved changes to memory stores are lost as well, and background commands are not restarted.